Events that arise in a trial and the bodies that oversee it carry short forms in protocol writing. An Adverse Event is AE, a Serious Adverse Event is SAE, an Unanticipated Problem is UP and a Disease-Related Event is DRE. For oversight, the Data Safety Monitoring Board is DSMB, the Safety Monitoring Committee is SMC, the Independent Safety Monitor is ISM, the Institutional Review Board is IRB, the Ethics Committee is EC and the Office for Human Research Protections is OHRP. All ten appear under 10.3 Abbreviations in FDA-Clinical-Protocol-Template.md, in Anthropic's anthropics/healthcare repository.